**Diagnosing 404, 400 and 409 responses from the Confluence Cloud REST API**

The endpoint reference of the confluence-api skill, part of the confluence plugin in Anthropic's claude-tag-plugins repository, ties several common error codes to specific mistakes. Starting from the status code narrows the search.

**404 on every call.** Check the base URL. The Confluence API sits under the `/wiki` prefix and not at the site root, so the base should look like `https://your-domain.atlassian.net/wiki`. Leaving out `/wiki` produces 404s on all requests. Jira on the same Atlassian site behaves differently: it is at the root, with paths such as `/rest/api/3/...` and no `/wiki`.

**400 on a v2 request with a body.** Inspect the types of the ID fields. In v2 bodies, `spaceId` and `parentId` must be strings, and a JSON number is rejected:

```
{"spaceId": 123}      → 400
{"spaceId": "123"}    → correct type
```

**400 when creating a page.** Read the message. If it says "A page with this title already exists", the title collides with another page in that space. Titles are unique per space, so the new page needs a different title.

**409 Conflict on an update.** Look at the version field. Each PUT to a page, blog post, comment or property must carry a `version.number` exactly one greater than the version that was read. A page read at version 4 is updated with `"version":{"number":5}`. The reference names a forgotten increment as the #1 source of `409 Conflict`, which makes it the first thing to check when this code appears.